By default, calling `interrupt()` in the Claude Agent SDK for TypeScript stops background agents and workflows along with the turn. Release 0.3.246 added a way to abort just the current turn while that background work continues. It does not help with one-shot string prompts, where the background agents and workflows still stop. The option that enables the narrower interrupt is `perTaskStopAffordance`.